**Comparison: testing a scenario and testing a change in BlackRock Advisor Center**

Financial advisors who use the BlackRock Advisor Center connector for Claude can ask two kinds of "what if" question. One varies the market conditions around a portfolio, and the other varies the portfolio's contents. The connector's listing in the Claude marketplace describes both.

| | Stress testing | Comparing alternatives |
|---|---|---|
| What varies | The scenario, historical or hypothetical | The investments under consideration |
| What the listing says an advisor can do | See which positions drive the outcome | Compare investment alternatives and evaluate potential changes |
| Cases in the suggested prompts | A 20% market drop, a recession, rising rates | Replacing a fund, measuring a client portfolio against a model portfolio |

A stress test suits a question about how current holdings would fare, as in "How would this portfolio hold up in a recession or if rates rise?" A comparison suits a question about a different holding or allocation. The fund replacement prompt asks for the impact on both risk and cost. An advisor can also browse model portfolios, for example to find one for a moderate-risk income client, and can construct proposed allocations.

The connector's analysis tools include `analyze_scenarios` and `compare_performance`, whose names echo these two activities. The other analysis tools are `analyze_portfolio`, `analyze_risk`, `analyze_characteristics`, `analyze_opportunities`, `analyze_fund_health`, `analyze_esg`, and `project_wealth`.